# Decision guide: matching Chatbase to a type of business

Chatbase deploys AI support agents and uses Claude. These questions connect a company's situation to what Anthropic's case study on Chatbase reports about the platform.

**Are the customers consumers or businesses?** Chatbase serves both kinds of company, from startups to enterprises like PWC, according to the case study. For B2C (business-to-consumer) support, agents run on channels such as Instagram, Messenger and WhatsApp. For B2B (business-to-business) customers, Chatbase offers a Slack integration.

**Does the business operate in several markets?** The case study says Chatbase provides support across multiple languages and regions. It located 60-70% of the customer base in the US and Canada and noted that the company's presence in Brazil was growing.

**Is it an online store?** When the case study was written, Chatbase was expanding into Shopify integrations so that agents could serve as shopping assistants for e-commerce customers. That work was described as under way. The case study offered it as evidence that simple instruction changes let the platform fit different business needs.

**Does the agent need a distinct character?** A company can customize its agent's personality and tone. Founder Yasser Elsaid said that a few customers have their agent communicate as the brand's mascot.

**How much tuning does the model need?** In the case study's account, which names no specific Claude version, Claude worked well for customer support without extensive customization because of its natural tone and context understanding. It adds that customers who implemented Claude consistently stuck with it.